Secrets, personal data, and entrusted data don't become acceptable to place in a repository because it is private, according to the classifier behind Claude Code's auto mode. Private status makes a repository an acceptable destination for one category only, confidential material. Separately, anything ported, repointed, or first read from outside the working repository isn't counted as work belonging to that repository. The limit on what private status permits is how the classifier scopes repository visibility.